**Creating and maintaining a blocked list in Zoom Phone**

Creating a blocked list in Zoom Phone takes a POST to `/phone/blocked_list`, an operation with the ID `addAnumberToBlockedList`. A GET on that path, `listBlockedList`, returns the existing lists. For one list at `/phone/blocked_list/{blockedListId}`, an integration reads it with GET (`getABlockedList`), changes it with PATCH (`updateBlockedList`) and removes it with DELETE (`deleteABlockedList`). The Zoom plugin's Phone API reference, kept in Anthropic's knowledge-work-plugins repository, groups these five operations under the tag Blocked List.